A support agent for an online cooking school keeps getting the same complaint: viewers of the big live demonstration cannot turn on their camera or microphone. He asks the developer whether the embedded Zoom player is broken.

Those limits are expected in a webinar. According to the Meeting SDK webinars reference in the Zoom plugin, part of Anthropic's knowledge-work-plugins repository, attendees (the audience role in a webinar) have restricted capabilities. They cannot send video, and they cannot unmute themselves unless they are promoted. They can still watch the video, listen to the audio, ask questions through Q&A and raise a hand. Chat is available to them as well, to panelists or to everyone, provided it is enabled. The agent can point viewers to Q&A or the raised hand when they want to take part.